**A teammate told me Anthropic shuts off Claude Haiku 5.5 on October 7, 2027. Should I put a hard cutover in the calendar for that day?**

Your teammate has the right date and the wrong meaning. The commitment for Claude Haiku 5.5 (`claude-haiku-5-5`) is retirement "not sooner than" October 7, 2027. That makes the date the earliest point at which the model can be retired, not a fixed shutdown day. It falls one year after the release on October 7, 2026, and the model's status is Active (latest). Plan on the model being available at least until then, and check Anthropic's Model deprecations page, which covers lifecycle status and retirement commitments for each Claude model.